**Q: Once a Claude Managed Agents session finishes its task, the transcript gets thrown away automatically, right?**

No. In Claude Managed Agents (beta), a session is a running agent instance, and it is a stateful resource. Its transcript persists until you delete it, so finishing the task does not remove it.

Claude Managed Agents is also not eligible for zero data retention (ZDR). There is one exception: self-hosted Managed Agents under Legacy ZDR. Both parts of that condition apply, meaning the agents are self-hosted and the arrangement is Legacy ZDR. Sessions that run in an Anthropic-managed cloud sandbox fall outside the exception. If you don't want old transcripts kept, delete them yourself.